**Q: Just checking before I spend time on it: the Claude Code Migration Kit feasibility report can end by telling us not to migrate at all, yes?**

Yes, it can. The feasibility prompt (`prompts/00-feasibility.md`) in Anthropic's Claude Code Migration Kit ends the report with one of three verdicts: migrate now, later, or don't. It states that "don't" is a valid outcome of a fully sketched plan.

Alongside the verdict, the report names the single fact that would change it. That fact must be one the repository can't tell you, and the report explains how to check it in under a day. The report then closes with what was read and what was run.